**Will the latency workflow rewrite a prompt that another team owns?**

*Our system prompt belongs to another group, and the Claude model we call is fixed by contract. Do I have to spell that out before running `/claude-api latency-optimize`?*

You can state anything that's off limits, but the default already leans your way. In this Claude Code workflow, anything that looks owned or pinned, such as a prompt someone owns or a model pinned by contract, is left as it is. The workflow treats that as an assumption and names the untouched item alongside the first change it proposes, so you can see what was excluded and correct it. It asks you directly only if the code makes the assumption doubtful.